A desktop publishing assistant gets a 14-page results note with unlabeled graphs and tables that show no origin. He needs to know what to fix in layout alone. The formatting checks in the quality checklist of the earnings-analysis skill, in Anthropic's anthropics/financial-services repository, list six conditions for an earnings update report. Page 1 has a summary box and key bullets. All tables have source lines. All figures are numbered and captioned. The estimates table shows old vs. new. Between 8 and 12 charts are embedded throughout. The report is 8-12 pages, "not too long, not too short." His note misses at least three of these: it has to come down to 12 pages or fewer, every figure needs a number and caption, and every table needs a source line.